The discover-brand skill in the Brand Voice plugin for Claude Cowork has a description field that lists the requests it should be used for. Among the phrases quoted there are "discover brand materials", "find our style guide", "where are our brand docs", "audit brand content", "do we have a style guide", "discover brand voice" and "find brand assets".